Suppose the candidates for the first word of an answer are "Quantum" at 30%, "Great" at 23%, and "Are" at 19%. A Claude model answering through the Anthropic API, for example "claude-haiku-4-5", will not necessarily choose "Quantum" even though it ranks highest. The purpose is responses that read naturally and vary, and the method behind it is a mix of probability and controlled randomness in the generation stage.